A request that lists an organization's federation rules in the Claude API can include a version string such as `2026-10-21` in its headers, though it does not have to. On List Federation Rules (`GET /v1/organizations/federation_rules`), the optional header for this is `anthropic-version`, written in curl as `-H 'anthropic-version: 2026-10-21'`. Authentication, by contrast, is mandatory and uses an `org:admin` OAuth access token, never an Admin API key.